A bill for Claude Platform on AWS can come out higher than the monthly limit an admin chose, or higher than the usage tier's spend cap. Requests keep succeeding until the spend figure, computed at list prices, catches up with recent usage, and that can take about 2 hours. The usage beyond the threshold during that lag is the overshoot, and you pay for it.